# Test plan for a token endpoint that accepts Managed Agents grants

Use these cases to exercise an OAuth authorization server that exchanges workload authorization grants for access tokens. A grant is the short-lived JWT that Anthropic signs to identify an agent in Claude Managed Agents and its organization. The feature is in beta, and you request access in order to test your server.

A well-formed grant has a decoded header of this shape:

```json
{
  "alg": "ES256",
  "typ": "oauth-wag+jwt",
  "kid": "key-..."
}
```

`alg` is the signing algorithm, `typ` marks the JWT as a workload authorization grant, and `kid` names the signing key. In the table, "reject" means returning a standard OAuth error such as `invalid_grant` or `invalid_scope`.

| Case | Expected result |
| --- | --- |
| `typ` is anything other than `oauth-wag+jwt` | Reject |
| `alg` is `none` or an HMAC algorithm | Reject |
| `alg` differs from the `alg` of the key that `kid` names | Reject |
| The grant arrives a minute after it was issued | Reject, because a grant lasts 45 seconds at most |
| The `jti` was already accepted once | Reject as a replay |
| The `scope` parameter asks for more than the caller is allowed | Reject |
| The claims include a name that the server doesn't know | Ignore that claim and continue |
| `kid` is missing from the cached key set | Refresh the key set, then verify |

The last row exists because Anthropic rotates its signing keys. Add one more test for the background path: the server should also refresh the key set at regular intervals, whether or not an unknown `kid` has arrived.